The redirect URL `http://localhost:8080/callback`, registered in the Asana OAuth app used with Claude Code, points at `localhost` on purpose. The Asana plugin's `/asana-setup` command notes that this is correct: Claude Code is a local client, and it catches the OAuth callback on the user's own machine. According to the plugin's README, a local listener receives the authorization code. A user setting up Asana's V2 MCP server should enter the address exactly as given.